**Does clearing chat history in Claude for Word delete what Anthropic has?**

*I cleared my chat history in the Word add-in, so the files I attached are deleted everywhere now, correct?*

Not correct. If you sign in to Claude for Word with a Claude account and connect directly to Anthropic, the add-in sends your conversations to Anthropic. That includes the content Claude reads from your document and any files you attach. Clearing chat history removes only the copy stored in your browser; it does not delete the messages or attached files that Anthropic keeps. On the backend, inputs and outputs are deleted within 30 days of receipt or generation, apart from the cases in Anthropic's article "How long do you store my organization's data?".